**What kinds of projects is `strict: true` actually meant for? Trying to decide whether it's worth turning on.**

On the Claude API, strict tool use makes Claude's tool inputs follow the JSON Schema in a tool's `input_schema`. Two use cases are common.

The first is validated input for one tool. A `search_flights` tool marked strict gets parameters that match its schema exactly, so an integer field holds `2` and not `"2"`.

The second is a multistep agent with several tools, such as a travel planner that has both `search_flights` and `search_hotels`. Marking each one strict gives every step guaranteed parameters, which makes the whole workflow more reliable.

In both cases the guarantee applies when the response's stop reason is `tool_use`, so check that value before running anything.